**Worked example: a January chargeback export for finance**

A finance team asks for a CSV that allocates Claude spending to internal teams, each of which has its own workspace. Workspace chargebacks and CSV export are typical jobs for the legacy Usage and Cost API in a Claude Console organization, next to daily usage reports, cache efficiency measurement, and budget alerts.

The engineer begins with the cost endpoint, authenticating with a Console Admin API key through cURL:

```bash
curl "https://api.anthropic.com/v1/organizations/cost_report?\
starting_at=2025-01-01T00:00:00Z&\
ending_at=2025-01-31T00:00:00Z&\
group_by[]=workspace_id&\
group_by[]=description" \
  -H "anthropic-version: 2026-10-21" \
  -H "x-api-key: $ANTHROPIC_ADMIN_KEY"
```

Suppose the response contains `"has_more": true`. The export is not finished, so the engineer sends the request again with `page` set to the returned `next_page` value and keeps going until `has_more` is `false`.

While building rows, the engineer finds costs whose `workspace_id` is `null` and labels them "default workspace," because that is the value reported for the default workspace.

Finance then asks two follow-up questions. The first concerns usage per API key. In the usage report at `/v1/organizations/usage_report/messages`, a group with a `null` `api_key_id` covers requests from playground in the Claude Console or the older Anthropic Workbench, which have no key. The same report may show an unfamiliar `svac_...` ID, an Anthropic-managed service account used for some Claude Managed Agents sessions that is absent from the list of accounts the organization created.

The second question is Claude Code cost per person. That answer comes from the cost endpoint of the beta Usage and Cost Analytics API with `products[]=claude_code&group_by[]=actor`, or as estimates from the Claude Code Analytics API.